Tomás defined a Claude Code subagent whose frontmatter sets `model`, and he dispatches it from agent view (`claude agents`, research preview). The session starts, but on a different model than the subagent names.

Dispatching such a subagent is a way to override the model for one background session: he begins the prompt with the subagent's name or mentions it as `@name`. Two things stop its `model` from being used.

The first is an active `/model` choice in the dispatch input. He clears it there:

```text
/model default
```

The second is having launched agent view with `claude agents --model`. In that case he opens it again from his shell without the flag:

```bash
claude agents
```

With both overrides gone, the subagent's frontmatter `model` can take effect.